**Q: I'm writing error handling for service account updates against the Claude API. Are there endpoint-specific error codes, and where in the response do I find them?**

Yes, there is one. The Update Service Account endpoint, `POST /v1/organizations/service_accounts/{service_account_id}`, can return the error code `sandbox_egress_restricted` with HTTP status 403. The code appears in the response body as the value of `error.details.error_code`, so that is the path your handler should read and compare.

This code comes on top of the general HTTP errors that any Claude API method can return, which means your handler still needs a fallback for responses without it. Plan for one more case as well: trying to update an archived service account returns HTTP status 400.